**Authentication methods covered by Tenant Restrictions**

Tenant Restrictions limit Claude access on a corporate network to approved organizations, and they support four authentication methods: web access at claude.ai, desktop and app access, API key authentication, and OAuth token authentication. The feature is available to members of Enterprise plans and Console organizations, so an administrator there can apply it to browser users, app users and API callers alike.